`idle release no longer held` appears in a Claude Code self-hosted runner's log once a `--hold-idle-file` hold has lapsed. The hold, which keeps an idle session while the host touches a file, ends three minutes after the last `touch`. The log message follows within about one more minute, and the runner releases the session. `--hold-idle-file` needs Claude Code v2.1.311 or later, and self-hosted environments are in public beta on Team and Enterprise plans.